An independent consultant proposes a notebook that mostly ports a pattern from an outside framework. A reviewer needs wording that explains the refusal and leaves the door open. The `review-issue` command in Anthropic's claude-cookbooks GitHub repository (`.claude/commands/review-issue.md`), which has Claude draft replies to issues, supplies an example Proposal Decline Response.

It begins "Hi @username, thanks for the detailed proposal!" and then gives the reason: "While the concept is interesting, we focus our cookbooks on demonstrating Claude's native API capabilities directly." Three questions follow, about the Claude API features showcased, the difference from existing documentation, and whether users can run the work self-contained. The template closes with a conditional offer: "If you can reframe the proposal around these questions, we'd be happy to reconsider. Thanks for your engagement with the SDK!" Reconsideration depends on the contributor reframing the idea.